A consultancy supports two clients' Claude assistants: a bakery chain's ordering bot and a ferry operator's timetable bot, the second running on Claude Platform on AWS. It wants to know whose inbox hears about a storage problem at each.

For a customer-owned bucket in Enterprise Frontier Safeguards (EFS, in beta), the recipient of a failed-check email depends on the platform. By default, Anthropic usually writes to the organization's members who can manage encryption keys. On Claude Platform on AWS and on Claude Models on Google Cloud (Anthropic managed), the message usually goes instead to whoever completed the organization's setup.

For the ferry operator, the consultancy should find that one person. For the bakery chain, if it uses neither of those two platforms, it should identify the key managers. In both cases the email is usual, not guaranteed.